**Our organization signed a BAA with Anthropic. Does that automatically cover Claude Code however we run it?**

It doesn't cover every setup. An executed Business Associate Agreement (BAA) with Anthropic extends to Claude Code in two configurations, and which one you can use depends on what is available for your organization.

The first is the HIPAA configuration, which applies to local sessions in the Claude Code CLI or the Code tab in Claude Desktop with a Claude for Enterprise account, once the organization has HIPAA enabled and the required configuration applied. The second is Claude Code with Zero Data Retention (ZDR) enabled for the relevant organization. ZDR isn't available to all organizations, so don't assume that route is open to yours.